Overdue bills, reimbursements that are stuck, vendor credits not yet applied, receipts or memos that are missing, unusual amounts, personal spend and possible duplicates are the items an accountant can ask Claude to look for in a client's Ramp business. One check covers them all. It is the problem sweep offered by the NumbersGame Ramp plugin, which is listed on the Claude marketplace.